Requests through a game studio's MCP tunnel began failing right after a developer ran a cleanup job that retired old certificates. Every call in the job had succeeded, so he assumed nothing could be wrong.

The job used the Claude Admin API's beta Archive Tunnel Certificate endpoint, `POST /v1/organizations/tunnels/{tunnel_id}/certificates/{certificate_id}/archive`, and it archived the only certificate still active. The endpoint allows that. Archiving the last non-archived certificate is permitted, but the tunnel then rejects MCP traffic until a new certificate is added.

His fix is to add a new certificate to the tunnel. On later rotations, adding the replacement before archiving the old one keeps the tunnel from being left with none. The endpoint is also deprecated, superseded by `/v1/tunnels` on the Claude API, and will be removed after a migration window.